**Q: Does the AthenaHQ plugin for Claude have tools that remove data? What are they called?**

It does. The deletion tools listed for the AthenaHQ plugin in the Claude marketplace include the following:

- `delete_brand_facts`
- `delete_content`
- `delete_location`
- `delete_pillars`
- `delete_prompt`
- `delete_topic`

Singular and plural forms vary between related tools: the list has `delete_pillars` but `create_pillar`, and `delete_prompt` but `create_prompts`. AthenaHQ is a Generative Engine Optimization (GEO) and Answer Engine Optimization (AEO) platform, and the plugin's access is limited to the organization and websites available to the authenticated AthenaHQ account.